Rocket, which generates websites from a single prompt, built its platform on Claude Sonnet 4 from the beginning. When users said its designs looked outdated, the team considered moving design generation to a different model. According to Anthropic's case study, it found that the switch would cost it the code quality and comprehensiveness it had spent months optimizing with Claude. Rocket declined that tradeoff and invested more deeply in Claude's capabilities to get both depth and design quality.